After a compromised Claude Enterprise MCP tunnel has been archived, the organization can still list custom connectors aimed at that tunnel's domain. Each one has to be taken out, and the task belongs to an Owner rather than the engineer who runs the stack. The place to do it is https://claude.ai/admin-settings/connectors, reached in the admin settings as **Organization settings > Connectors**. An Owner who finds this tunnel's connectors already removed skips the step.